**How to keep a Claude API app running after leaving a Max, Ultra, or Team plan**

These steps are for a developer whose Claude Console organization has run on the monthly API credits included with a Claude subscription, and who intends to cancel or downgrade to an ineligible plan such as Free or Pro. A refund has the same effect on credits.

1. **Note what ends and what remains.** No new credits are issued once the plan ends. The credits already in the organization can be spent up to their expiry date, which is listed under **Promotional credits** on the Console Billing page.

2. **Find the app's real monthly cost.** Open the Cost page at `platform.claude.com/spending/cost`, where the Console tracks spend. The total depends mostly on the model the app calls and on how frequently the app runs, so review those two things first.

3. **Reduce consumption before paying for it.** Match the model to each task instead of routing everything to a single one. Where many requests share the same instructions or reference text, apply prompt caching to that repeated context.

4. **Arrange funding in the Console.** API usage is never charged to a Claude plan, so the subscription does not cover any shortfall. On `platform.claude.com/spending/billing`, purchase credits, turn on auto-reload, or do both.

5. **Understand which balance auto-reload feeds.** It adds to the purchased balance and looks only at that balance. It reloads when purchased credits reach the threshold, even while included credits remain.